**Matching names and working links speed up a CVP review**

A bug bounty hunter whose profile is hidden from the public, or a company whose certificate carries a different name than the organization being verified, has evidence to fix before applying. Anthropic asks that each link open correctly and be visible to the public, bug bounty profiles included, and that the evidence bear the name of the person or organization under verification. Meeting both conditions helps speed up review in the Cyber Verification Program (CVP), Anthropic's access program for verified security professionals.